To deal with their backlog of security findings, enterprises have an industry process for identifying, prioritizing, validating, and remediating exposures, called Continuous Threat Exposure Management (CTEM). Its weakness, as the claude.com case study on the cybersecurity startup Kai sees it, is that humans were meant to carry it out. Wherever a phase waits on people to investigate or coordinate, it turns into a bottleneck, and the vulnerability remains open to exploitation while the cycle is held up.